A freelance copywriter on a Max subscription heard from a client that they pick different Claude models inside Slack, and he went looking for the same control in his own account. He found nothing.

The feature his client described is model choice in Claude Tag, Claude's presence in Slack. Claude Tag is offered on Team and Enterprise plans only. Individual plans (Free, Pro, Max and Ultra) don't include it, and third-party deployments don't either, so a Max account can't get it. Even inside an eligible organization, the set of models a person can request isn't universal: it depends on what that organization allows. His client's options and another company's options may therefore differ.